A family-history app has been turning old letters into narratives with the Claude API for two years. Its developer has just arranged to be told when Anthropic staff view that content, and she plans a timeline chart reaching back to launch day.

The chart should begin at enrollment. Access Transparency, which writes `anthropic_access` events to the Compliance API Activity Feed, covers human access to content written to the Claude API on or after the enrollment date. It is not guaranteed to be retroactive. Events for access to content written before enrollment might appear, but a missing event for an older message proves nothing.

She should mark the enablement date as the start of reliable coverage and label any events about earlier content as possibly incomplete. There might also be a delay of up to 2 hours between enabling the feature and content being covered.